Both halves of a refuse-and-retry exchange with Claude need a beta before a credit token can be issued and redeemed, but they need not share it. An original request could send `server-side-fallback-2026-06-01` while its retry sends `fallback-credit-2026-07-01`. The other two accepted values are `fallback-credit-2026-06-01` and `server-side-fallback-2026-07-01`. That last one is rejected with a 400 error by Claude Models on Google Cloud (Google managed) and Amazon Bedrock. These four betas enable fallback credit.